Noor would rather not install extra software on her Mac, yet she needs to prove ownership of her bakery-supply domain to publish a Model Context Protocol (MCP) server.

DNS authentication for the official MCP Registry (currently in preview) accepts an ECDSA P-384 key pair, and that codepath works on LibreSSL, the `openssl` that macOS ships by default. In the server project directory she runs:

```bash
MY_DOMAIN="example.com"
openssl genpkey -algorithm EC -pkeyopt ec_paramgen_curve:secp384r1 -out key.pem
PUBLIC_KEY="$(openssl ec -in key.pem -text -noout -conv_form compressed | grep -A4 "pub:" | tail -n +2 | tr -d ' :\n' | xxd -r -p | base64)"
echo "${MY_DOMAIN}. IN TXT \"v=MCPv1; k=ecdsap384; p=${PUBLIC_KEY}\""
```

The commands generate the key pair in `key.pem`, encode the compressed public key in base64, and print a TXT record marked `k=ecdsap384`. Noor adds that record to the apex of her domain.